**No "Encryption keys" section on my Data retention page**

*A colleague sent me a KMS key ARN and told me to put it into Claude. I'm looking at Data retention and see nowhere to add it. What am I missing?*

Select **Organization** from the dropdown menu at the top of the page, which is the fix when that section isn't there. On Claude Platform on AWS, adding a key for customer-managed encryption keys (CMEK) goes like this:

1. Sign in to the Claude Console through AWS.
2. Open **Encryption keys** on the Data retention page.
3. Click **Add key** and enter a **Display name**.
4. Supply the **KMS key ARN** and click **Add**.

The Console is not the only route: adding and attaching the key can also be scripted through API endpoints.